# Three configuration stores in the Long-Horizon Coding Agent Demo, compared

The archived demo at anthropics/riv2025-long-horizon-coding-agent-demo, which has a Claude agent build apps from GitHub issues, keeps settings in GitHub Actions secrets, GitHub Actions variables and AWS Secrets Manager. The first two are set under Settings > Secrets and variables > Actions, while the agent itself reads the third at runtime.

**GitHub Actions secrets** hold AWS credentials and roles. `AWS_ACCESS_KEY_ID` and `AWS_SECRET_ACCESS_KEY` belong to an IAM user. The other three are IAM role ARNs output by the CDK deploy:

- `AWS_AGENTCORE_ROLE_ARN` is for invoking AgentCore.
- `AWS_PREVIEW_DEPLOY_ROLE_ARN` is for deploying previews.
- `AWS_INFRA_DEPLOY_ROLE_ARN` is for deploying CDK infrastructure written by the agent.

**GitHub Actions variables** hold names and identifiers. `AUTHORIZED_APPROVERS` is a comma-separated list of GitHub usernames who can approve builds. `AWS_REGION` is the region of the deployment, and `AGENTCORE_AGENT_ID` is the runtime ID from `make create-runtime`. `APP_CDK_STACK_NAME` names the stack for the agent-generated app, for example `canopy-app-stack`. Three CDK outputs describe previews: `PREVIEWS_BUCKET_NAME`, `PREVIEWS_CDN_DOMAIN` and `PREVIEWS_DISTRIBUTION_ID`, the last of which is used for CloudFront cache invalidation.

**AWS Secrets Manager** holds the API key and the GitHub personal access tokens (PATs):

| Secret name | Purpose |
|---|---|
| `claude-code/{env}/anthropic-api-key` | Anthropic API key, not needed if using Bedrock |
| `claude-code/{env}/github-token` | Default GitHub PAT, used as the fallback |
| `claude-code/{env}/github-token-{org}` | Optional org-specific GitHub PAT |

In these names `{env}` is the environment name, and its default is `reinvent`.